`create_context(cluster="staging")` illustrates a non-normative recommendation in SEP-2567 (created 2026-03-11) for Model Context Protocol (MCP) servers: tools that create state and return a handle, the ID used in later calls, should take parameters. The parameterized form costs one round-trip instead of two, and the state cannot exist half-configured.

```text
Preferred:
create_context(cluster="staging")

Less preferable:
create_context()
set_cluster(ctx, "staging")
```